"Prompt evaluation" is the second section of "Claude with Google Cloud's Vertex AI", a course on Claude Academy. After an opening lesson with the same title as the section, it presents a typical eval (evaluation) workflow and then has lessons on generating test datasets, running the eval, model based grading and code based grading. The section finishes with a quiz on prompt evaluation.